The m5-onboard skill, part of the cwc-makers plugin in the anthropics/claude-plugins-official GitHub repository, provisions M5Stack ESP32 devices and runs on macOS, Linux and Windows. Its port-discovery script, `detect.py`, reports the serial port of a plugged-in board. The skill instructs that the port be passed in exactly the form `detect.py` reports. The pyserial library abstracts the port lookup, but the name a user sees still looks different from one operating system to another.